Someone who is revising a GIF character for Anthropic's Claude desk pet can skip the Bluetooth Low Energy round-trip and send the character pack over USB instead. The pack is staged into `data/`, and then `pio run -t uploadfs` runs directly over the USB connection. One script in claude-desktop-buddy does both steps; with the bufo example pack, it is called as `tools/flash_character.py characters/bufo`.